**`usage.list_cost.amount` on my Managed Agents session looks a hundred times too big, and it's a string. What unit is it?**

Cents. In the Managed Agents beta API, `usage.list_cost` is the server-computed token cost at public list rates, and its `amount` field is an integer string counting cents rather than dollars. An `amount` of `"250"` therefore means $2.50. Convert it in Python like this:

```python
def dollars(list_cost):
    return float(list_cost.amount) / 100
```

The same helper works for the session's `usage.list_cost` and for each thread's `usage.list_cost`. Convert the values to numbers before adding several threads together, since adding the raw strings would concatenate them.